A new maintainer is asked to add an automated job that has Claude do some work on the repository, and she wonders what safeguards the existing jobs carry that hers must match. In the anthropics/claude-agent-sdk-python repository, the CLAUDE.md file answers under its heading on security hardening for GitHub Actions: workflow jobs that call Claude run with three protections.

The first is an egress-firewall runner, `ubuntu-24.04-firewall`, a GitHub-hosted runner that filters the job's outbound network traffic. The second is a network allow list, `.github/egress-firewall.yaml`, which names hosts those jobs may reach. The third is auto permission mode, set by passing `--permission-mode auto` in `claude_args` on every step that runs the Claude Code action.

The instruction in CLAUDE.md is "Keep them when you add or edit a workflow." It covers her new job and also any later edit to an existing one.